**Claude for M365, Windows, earlier store swapped in. Which folders hold what now?**

While the swap is in place, the data is split across two sets of folders in `Default\IndexedDB`.

The copied folders, meaning the earlier store's `.leveldb` and `.blob` folders that you copied in under their original names, hold the earlier chats and skills. They also receive everything the user creates from then on.

The renamed folders, whose names now end in `.bak`, hold the chats and skills created between the Microsoft 365 update and the swap. The add-in reads one store at a time, so chats from that period don't appear while the earlier store is in place.